Claude Tag supplies the authentication on requests that a Bundle credential covers. Take a Bundle attached to a support channel in Slack that holds a credential for `billing.example.com`. Claude runs a command such as `curl` to call that host over HTTPS. Claude Tag then allows the request and adds one of two things: the secret itself, or an access token that it gets using the secret. These credentials are managed with the Claude Tag API, in beta for Claude Enterprise organizations only.